A solo advisor uses unviewed notices from her custodian as a to-do list. She worries that letting an assistant gather client data will quietly change which ones look unread.

According to the Schwab read rules in Anthropic's Claude for Financial Advisors plugin, every Schwab tool reads, and one of them also changes something. `schwab-as-list-alert-details` marks each alert it returns as viewed in the advisor's Schwab alert inbox, in the advisor's name.

The rules tell Claude to leave that inbox as it found it. Claude must never call this tool to fill a field. It may call it only when the advisor asks what an alert says, and it must tell her first that reading the alert marks it as viewed. She hears about the side effect before it happens.